# Troubleshooting Plugins API responses: downloads and installation settings

These entries cover the Plugins API for Claude Enterprise organizations, called with an Enterprise Admin API key. Installation settings are the records that control who can use an organization-owned plugin, and they live under `/v1/organizations/plugins/{plugin_id}/installation_settings`.

**A download of `.../versions/latest/content` returns `400`.**
The content endpoint requires a version ID with the `pluginver_` prefix. Take one from the plugin's `served_version_id` or `latest_version_id`, or resolve it with `GET /v1/organizations/plugins/{plugin_id}/versions/latest`.

**The download returned `200`, but the file will not unzip.**
A success status does not prove that the transfer finished, and the response states no archive size to compare against. Treat the download as complete only after the archive opens.

**Every installation-settings call for one plugin returns `404`.**
Check who owns the plugin. Member-owned plugins have shares in place of installation settings, and these endpoints answer `404` for them.

**A write to `.../installation_settings/{target}` returns `400`.**
Only two forms of `{target}` are valid: the literal `organization`, or a group ID that begins with `rbac_group_`. Anything else, such as a group's name, is rejected.

**Setting a group target returns `404`.**
The group has to be one your organization can see in `GET /v1/organizations/rbac_groups`. List the groups there, using the `read:rbac_groups` scope, and copy the ID.

**Some writes return `503` with `x-should-retry: true`.**
Several installation-setting writes for the same plugin arrived together. The server processes them in sequence and may answer some with `503` without applying them. Pause for a second or two and resend, which is safe, and change the client to issue that plugin's writes one at a time.